A network engineer, Farid, filters outbound requests by URL path. He wrote a rule that permits exactly `/v1/messages` on Anthropic's API host, and developers report that some Claude Code requests are now refused.

His exact match is too narrow. Claude Code can also send model requests to paths under `/v1/messages/`, so a proxy that allows or inspects model requests by URL path should match `/v1/messages` as a prefix.

The host, `api.anthropic.com`, carries more than model traffic. Claude Code uses it for Claude API requests, including the WebFetch tool's domain safety check, feature flag fetches, and telemetry event logging.

For teams on Amazon Bedrock, Google Cloud's Agent Platform, Microsoft Foundry, or a signed-in Claude apps gateway session, model traffic goes to the provider or gateway instead. WebFetch still calls `api.anthropic.com` for its domain safety check unless `skipWebFetchPreflight: true` is set in settings.